"The one thing" is an entry in the sales-side playbook of the practice profile, the team document that the cold-start interview writes for Anthropic's commercial-legal plugin (claude-for-legal repository). The sales-side playbook applies when the company is the vendor. The entry holds the deal-breaker that the user named for sales-side deals, and every sales-side review checks it first.